**Tracing an answer back to where it was first said**

Kwame, a graduate researcher on the Pro plan, asks Claude, "What did we discuss about survey sampling?" The summary mentions a sample size he doesn't recognize, and he dreads scrolling through months of history to check it.

Past chat citations save him the scrolling. Chat search lets Claude look through previous conversations, and it is available on paid plans (Pro, Max, Ultra, Team and Enterprise) on the web, Claude Desktop and Claude Mobile. The search appears as a tool call in the current chat. When Claude references previous conversations through search, it shows citations linking back to the original chats.

Kwame follows the citation to read the sample size in its original context. Along with the citations comes the option to delete specific conversations, so if that chat was an abandoned draft, he can remove it.